For making Claude API tool calls asynchronous, Claude Platform has seven dedicated pages under `https://platform.claude.com/docs/en/agents-and-tools/tool-use/`. They are `async-tools.md`, `make-tool-calls-async.md`, `async-tool-loop.md`, `handle-async-tool-output-safely.md`, `manage-async-tool-calls.md`, `async-tools-with-other-features.md` and `async-tool-errors.md`. When the question is more basic, such as how a tool definition is structured, what `tool_choice` offers or how to handle a tool result, the destination is the tool use overview at `https://platform.claude.com/docs/en/agents-and-tools/tool-use/overview.md`.